**My nightly job reads our Claude Console organization's IP allowlist with a personal key. Now it should write too. Can I keep the key?**

Keep it for reading, but the write needs an access token. With the IP allowlist Admin API (beta), a Claude Console organization can read the list with any of these credentials:

- an access token with the `org:admin` scope
- a personal key or a service account key (one that isn't scoped to a workspace and whose linked account has the admin role)
- a Console Admin API key

Replacing the list is done with an access token. Because the `org:admin`-scoped token reads the list as well, your job can use it for both the `GET` and the `POST` on `/v1/organizations/ip_allowlist` instead of juggling two credentials.